**Will overlapping edits to one memory be merged?**

*Coming from git, I expect that if my agent appends a line to a memory file while someone updates the same memory elsewhere, I'd end up with both. True for Claude Managed Agents on a self-hosted sandbox?*

No. The agent's `write` and `edit` tools change only the sandbox's local copy, and the worker on your host syncs it later. If that memory also changed in the store since the previous sync, the next sync overwrites the file with the store's version. For a store attached with `access: "read_write"`, the appended line is gone, even though the tool call reported success.

The agent receives no notice. A warning in the worker's log is the only trace. Memory stores in self-hosted sandboxes are in beta.